**Which lifecycle rule expires `slab-manifest/`? I can't find it in the setup files.** *I figured every prefix in an Enterprise Frontier Safeguards bucket had an expiry.*

There isn't one to find. In a customer-owned Amazon S3 bucket for Enterprise Frontier Safeguards (EFS, in beta), no lifecycle rule in the setup files deletes objects under `slab-manifest/`, and Anthropic's software never deletes them either. They build up over time, and that's expected. Leave them in place while a workspace uses the bucket. Don't add your own expiration rule to fill the gap, because a rule that expires or archives objects makes the bucket fail **Test setup** and Anthropic's daily check. If you can't keep these objects, contact your Anthropic account team, unless you're deleting the storage destination.